For a quick check or a debugging pass on an iOS app built with the Zoom Meeting SDK, the partner-built Zoom plugin for Claude offers a 5-minute preflight and debugging checklist in `RUNBOOK.md`. Common problems have their own file, `troubleshooting/common-issues.md`, and a join/start pattern example is in `examples/join-start-pattern.md`. Other files address the lifecycle workflow, architecture, environment variables, and versioning and compatibility. All of them are linked from the plugin's `zoom-meeting-sdk-ios` skill, which lists the runbook under "Operations" and the rest under "Start Here".